An aquarium's exhibit guide, built on Claude, is being handed from the agency that made it to an in-house developer. The limits are in place, but the handover notes say nothing about upkeep. She needs a checklist for keeping the guide non-promptable, the Claude Platform classification that depends on limits the product enforces.

Five practices keep those limits working:

- **Screen requests and replies** with a lightweight model, and decline anything outside the task.
- **Check for workarounds**, meaning other ways to reach Claude that skip the limit.
- **Test the limit** by trying to break it before launch and again when the model, the prompt or a feature changes, and record the results.
- **Monitor the limit** for replies that go past it, and throttle or block people who repeatedly try to get around it.
- **Fix gaps in the limit.** If a gap can't be fixed promptly, treat the offering as promptable.